**Q: Claude Code clearly said my model was `saved as your default for new sessions`, but the next session opened on the old model. Doesn't that message guarantee the save?**

Not on versions before v2.1.265. Those versions showed `saved as your default for new sessions` even when the write to your user settings file, `~/.claude/settings.json`, had failed, so check which version you're running. From v2.1.265, a failed write produces a notice containing `for this session only · couldn't save it as your default`, followed by the reason: either `can't be written (<code>)` with an operating system error code, or `isn't valid JSON`. After a failed write, the session uses the model you picked while the default stays at its old value.